The manager of a bike retailer wants a weekly report drawing on the ledger, the CRM, the online store and the card processor. He has little patience for waiting, and he does not want to be interrupted by errors halfway through.

The parallel-pull rule in the report-builder skill of Anthropic's Small Business plugin addresses both concerns. Every call to a data system goes out in one batch, never one after another. The skill's reasoning is that reports commonly touch four or five systems, and serial pulls turn a thirty-second skill into a two-minute wait that owners will not sit through twice. If one system fails, the failure is recorded internally and surfaced in the report appendix, never mid-stream. The manager finds any failed pull listed there.